The lifetime of a dynamic workflow run in Claude Managed Agents (beta) is 24 hours by default. The agent can set a shorter lifetime, and a system prompt line can ask it to:

```text
Give the run a one-hour time limit.
```

Choose a limit a few times longer than the work should take, and keep it under 24 hours.